# Briefing for in-house counsel: Claude for Legal

**What was released.** In the article "Claude for the legal industry," Anthropic announced 12 new plugins tailored to specific legal work and practice areas, along with 20+ new MCP connectors linking Claude to software the legal industry already relies on. An update to the article later noted that Claude for Legal now includes ready-to-use artifacts for legal work.

**Background.** Anthropic reported that, in the months after its first legal plugin came out, no knowledge-work function had more engaged Claude Cowork users than legal professionals.

**Multi-document and recurring work.** Claude Cowork offers the legal connectors and plugins for jobs that cover many documents. Anthropic names three: drafting a note on regulatory developments for the board, clearing a product feature for launch, and triaging a batch of contracts. Recurring jobs, including weekly regulatory update sweeps and intake triage, can be automated with scheduled tasks.

**Continuity on a matter.** Projects give matter teams a persistent workspace that retains precedents and prior drafts from one conversation to the next.

**Expert networks and skills.** Three connectors come from two providers in this category:

- TopCounsel, from The L Suite, is for any in-house counsel. It helps find the right outside counsel for a specific matter, drawing on The L Suite's proprietary dataset and ranking algorithm.
- Lloyd, also from The L Suite, is for that community's members and connects Claude with the Braintrust member platform.
- Lawve AI is a curated library of legal AI skills that can be searched from inside Claude. Practicing lawyers, in-house counsel and legal technologists wrote the skills.